**A directory path that survives `cd`**

A Claude Code hook (a handler run automatically at a lifecycle event) may need the directory the session works from, for example its worktree, even after Claude has run `cd`. From v2.1.359 onward, the hook's JSON input provides that absolute path as `session_root_dir`, and a `cd` does not alter it. The value is no proof of user approval, since Claude is able to move the session on its own. If the goal is the worktree belonging to a subagent, the right field is `cwd`, the working directory when the hook is invoked.

```json
{
  "cwd": "/home/user/my-project",
  "session_root_dir": "/home/user/my-project"
}
```